If a colleague points Claude API spans at a different endpoint, alters what gets exported, or adds a new OpenTelemetry destination, the organization's admins can be told about it. They can also hear when a destination, an OTLP endpoint that receives spans, has deliveries that keep failing or gets disabled by the API. This is done through email notifications for OpenTelemetry destinations.